**A million tokens of context for a team on AWS**

A team working on AWS that needs a 1M token context window had two routes to it on September 1, 2026: Claude in Amazon Bedrock and Claude Platform on AWS. Both carried the model launched that day, Claude Fable 5.1, which has that window by default, writes up to 128k output tokens, and uses adaptive thinking that is always on. Outside AWS, the model was offered through the Claude API, Claude Models on Google Cloud (Google managed), and Claude in Microsoft Foundry. Claude Mythos 5.1 launched with identical context, output, and thinking specifications.